**Memo to partner teams: your part in our return to release 0.17.0**

We operate self-hosted Claude Managed Agents and are rolling back to 0.17.0, the release that ran before our upgrade. Several of the required changes sit in systems that you own.

**Network team.** Releases 0.18.0 and earlier ignore an environment's own list of hosts. Please enforce those host limits in the firewall.

**Identity team.** The same releases ignore any changes to what a role may do, so those limits have to be enforced in the identity provider. Please also confirm the current value of `auth.issuers`, the setting for sign-in issuers. We will write that value over the one in the old configuration files, because with the stale value one person might be able to pass as another. Send us the group roles removed and the credentials replaced during or after the upgrade, and we will repeat each change in those files, along with removing hosts that are no longer allowed.

**Owners of our authorization service.** On 0.18.0 and earlier, the platform asks your service about a whole resource, such as a memory store, and never about its parts. Any rule that denies only a part has to deny the whole resource before we roll back.

**Database team.** These releases can stall behind PgBouncer 1.26 or later when it runs in transaction mode. If our PgBouncer fits that description, we need to leave transaction mode.

**Application developers.** Releases 0.17.0 and earlier can refuse the `self-hosted-2026-12-01` beta. Clients will be stopped during the rollback, and that is when the beta should be removed from them.